**Worked example: a Claude Code login error traced to OneLogin**

A company on a Claude Enterprise plan provisions seats with OneLogin SCIM and signs people in with OneLogin SAML SSO. A developer, Dana, reports that the Claude Code CLI shows an email mismatch error while authenticating. A colleague logging in through the browser sees "Please confirm your email," with the SSO callback displaying an address other than the one entered.

The admin knows that Claude matches an SSO login to a provisioned seat by email, as an exact string, and that OneLogin sets up SCIM and SAML in separate tabs that can read different profile fields. Three lookups follow:

| Location | Finding |
|---|---|
| Applications → [Claude app] → Parameters | Email attribute comes from Username |
| SSO tab → More Actions → Edit SAML Response | Email attribute comes from Email |
| Users → Dana | Username is `dlee`, Email is `dana.lee@example.com` |

The two values differ, which confirms the mismatch. The admin sets the Value of the SCIM email row to Email, checks separately that the SAML email attribute uses the same field, and clicks "Save."

Saving is not the end, because an incremental sync would not update records that already exist. The admin reprovisions Dana through Users → Dana → Applications → Re-provision, and runs the Re-sync or Sync All option in the Provisioning tab to cover everyone else. Had nothing appeared to trigger, the fallback was to remove the affected people from the app and re-assign them.

With the corrected address showing in the provisioning log, Dana runs:

```bash
claude auth login --enterprise
```

She confirms that the email matches her provisioned seat.